**Q: Claude Cowork's first draft for our internal Q&A agent is decent, but it doesn't sound like us and I can't tell which parts to double-check. Any quick fixes?**

There's one for each problem. For the voice, drop an example you like into the working folder, the folder of reference files Claude has access to. Claude matches the example's structure and voice.

For the review, add this line to your prompt:

```
flag anything you're not confident about
```

With the uncertain parts marked, you know where to look first when you go through the draft. Both changes are small, and you can make them together before asking Claude for the next version.